"My approval function for Claude's tool calls records decisions in a plain shared map. That's fine, right? A turn's tool calls get processed in sequence by the Go tool runner, so nothing can collide."

That assumption is wrong. The Go SDK's tool runner (`BetaToolRunner`, beta) runs the handlers for one turn concurrently. When Claude requests several tool calls in a single turn, more than one handler can be inside your approval function at the same moment.

The approval gate still belongs in the handler, ahead of the work, since the runner always runs the tools and the surrounding loop can't deny a call. It has to be safe to call in parallel, though. For your function, that means synchronizing access to the shared map, or to any other state that the handlers have in common.